**Q: Does Claude Code track productivity itself, or do we have to build our own reporting?**

Claude Code comes with its own productivity metrics tracking, called Activity Metrics. According to Anthropic's guide "Scaling agentic coding across your organization," the insights in Activity Metrics include five areas:

- Lines of code accepted
- Suggestion accept rate
- Activity trends
- Spend tracking
- Team insights

Together these show how much code developers accept and use from Claude Code, how well its suggestions align with a team's needs, daily active users and sessions, organization-wide and per-user spending, and individual developer metrics such as average daily spend and lines per day.